An integration engineer is reading the response that lists an exchange's credentials for Tres Finance, and he cannot tell which attribute to show a person and which to send back. The tres-wallets-upload skill, part of the TRES Finance plugin for Claude Code, defines all four attributes returned for each field by the TRES `exchangeRequiredFields` query:

- `name` is the credential field key.
- `description` is the human-readable label to show the user.
- `mapping` is the key used when constructing `platformKeys`, the value that carries the credentials when the account is created. An example is `platform_keys.api_key`.
- `type` is used to determine the input type.

His question resolves into two attributes. The text a person reads comes from `description`, while the value that person supplies is paired with `mapping` when `platformKeys` is built.